**Third-party coding tool, requests go out under the vendor's account, we hold an exemption. Covered for the Cyber Verification Program?**

Not at this time. A data retention exemption is Anthropic's authorization for your organization to use Claude Fable or Claude Mythos models under Legacy ZDR. For the Cyber Verification Program, that exemption doesn't cover requests that a third-party product sends from its vendor's account. The person at the keyboard makes no difference: an engineer on your own staff who uses the vendor's coding tool is still generating requests from the vendor's account, and those fall outside your exemption. For more information, including whether your exemption covers the program at all, ask your Anthropic account team.